**Locking down networking for agents on AWS or GCP**

*We're moving our Claude Agent SDK agents to the cloud. Do we have to pick between gVisor-style isolation and the provider's network features?*

No, they stack. A cloud deployment of Claude Code or Agent SDK agents can pair any of the isolation technologies (the sandbox runtime, containers, gVisor or VMs) with cloud-native network controls.

Two controls shape the network. Run the agent containers in a private subnet that has no internet gateway. Then configure cloud firewall rules, such as AWS Security Groups or GCP VPC firewall, to block all egress (outbound traffic) except traffic to your proxy. That proxy is the component that validates the agent's requests and forwards them to external APIs.